Directory-linked members of a Claude for Government organization can end up with the **User** role even though nobody mapped a group to **User**, and such a mapping is unnecessary. Anyone whose groups are all unmapped receives that role, everyone else receives their mapped role, and only a Primary Owner is exempt. Before this behavior begins, roles stay as they are unless a rule moves a member to another organization. What switches it on is the organization having a group-to-role mapping on the Group mappings page.